**I've only paged through lists by page number before. Is it right that Zoom's GraphQL API uses cursors instead?**

Yes. The partner-built Zoom plugin's GraphQL reference (in `anthropics/knowledge-work-plugins`) describes the beta Zoom GraphQL API as using cursor-based pagination. A cursor is a marker for a position in the list, and you pass it as `after`:

```graphql
query PaginatedUsers($cursor: String) {
  users(first: 100, after: $cursor) {
    edges {
      node {
        id
        email
      }
      cursor
    }
    pageInfo {
      hasNextPage
      endCursor
    }
  }
}
```

The results come back as `edges`, each with a `node` (the user record) and its own `cursor`. Alongside them, `pageInfo` reports `hasNextPage` and `endCursor`, the value to pass as `after` on the next request.